**Using a URL as an MCP client's ID**

An MCP client can identify itself to an authorization server with a web address such as `https://app.example.com/oauth/client-metadata.json`. When an authorization request arrives with that `client_id`, the authorization server retrieves the JSON found at the address and validates it. The address needs the `https` scheme and a path. The JSON needs, at minimum, `redirect_uris`, `client_name` and a `client_id` that is an exact match for the address. In Model Context Protocol authorization, the hosted file is called a Client ID Metadata Document, or CIMD.